Claude Cowork received a set of organization controls on April 9, 2026, which Anthropic introduced to help teams deploy it company-wide. Four were named at the top of the announcement: role-based access controls for Enterprise, group spend limits, expanded OpenTelemetry observability, and usage analytics that let admins see Claude Cowork adoption. The release coincided with Cowork becoming generally available on all paid plans.